**Q: My GKE cluster now lists both Agent Sandbox API versions. What do I run first to move a Claude Managed Agents `cma-sandboxes` release to `v1beta1`?**

Delete the warm pool, upgrade the release, and restart the dispatcher:

```sh
kubectl -n cma delete sandboxwarmpool cma-sandbox
helm upgrade cma oci://us-docker.pkg.dev/anthropic-public-registry/sandboxes/charts/cma-sandboxes --version <newer version> --namespace cma -f cma-values.yaml --wait
kubectl -n cma rollout restart deployment cma-dispatcher
```

The warm pool of ready pods is empty on GKE, but what the earlier controller recorded on it would stop a later `helm upgrade`. Before upgrading, move image digests or `image.tag` if you set them, and remove `gke.sandboxAPIVersion` if you set it.

Avoid Helm 4.0.0 to 4.1.0: those versions delete an object whose API version changes, so the chart refuses any upgrade with them while both versions are served. These commands are for clusters below GKE 1.37.2-gke.1325000.